**Q: Surely Claude Opus 5.5 only looks cheaper than Opus 5 because the prices changed?**

Pricing explains a small part of it. On Anthropic's SWE-bench Pro subset, cost per solved task fell 78% from Claude Opus 5 to Claude Opus 5.5, and recalculating at Opus 5's prices still gives about 69%. Each model ran at its default effort (the setting for how much thinking, tool calling, and self-verification it does), and that default moves from `high` on Opus 5 to `medium` on Opus 5.5. The score barely changed: 91.9% of tasks solved before, 92.8% after. When the older model already solves most tasks, as here, the cost of each attempt is what determines the saving.